**How to find which tool field changed after a `tool_schema_changed` report (Python)**

You are replaying `thinking` blocks to Claude Fable 5.1 on the Claude API, and a turn reports `prefix_binding_mismatch` with `pattern=tool_schema_changed`. This comes from preserved thinking's prefix check, which requires the conversation before a thinking block, tool definitions included, to be unchanged. The pattern does not say what moved. The API uses the same word for a description edit and for an `input_schema` edit, so you have to compare the two requests yourself.

1. Log the tool list sent on every request.
2. Match tools by name, not by position. Reordering tools does not break the check, so a positional diff would flag harmless differences.
3. Compare the description and the schema separately.

```python
def changed_fields(old_tools, new_tools):
    old = {t["name"]: t for t in old_tools}
    for tool in new_tools:
        before = old.get(tool["name"])
        if before is None:
            continue
        for field in ("description", "input_schema"):
            if before.get(field) != tool.get(field):
                print(tool["name"], field)
```

Do not dismiss a hit on `description`. Tools are compared as complete definitions (name, description and `input_schema`), and rewording a single description mid-conversation invalidates all thinking minted before the rewording.

To stop the break from recurring, freeze each tool's text when the conversation starts and send that same text until the conversation ends. When the available tools must change, add or withdraw them by reference. Under the `inline-tools-2026-09-15` beta there is another route: append a `tool_addition` that carries the new definition.